Browser use is a tool that Claude Haiku 5.5 supports and Claude Haiku 4.5 does not. Its identifier is `browser_toolset_20260801`, and it is meant for tasks inside webpages. It should not be confused with `computer_toolset_20260801`, the similarly named toolset through which Claude Haiku 5.5 supports computer use. A project that wants the browser use tool and currently calls Claude Haiku 4.5 has to move to a model that supports it, such as Claude Haiku 5.5.